Dmitri looks after his company's AWS account. A colleague wants to run a cleanup command from a demo repository, and before agreeing, Dmitri asks exactly which stored settings it will erase.

The repository is Anthropic's Long-Horizon Coding Agent Demo, built for AWS re:Invent 2025 and since archived. Its `make reset` command wipes all agent state so that the agent can start fresh, and one of its steps clears three SSM parameters:

- `/claude-code/current-issue`
- `/claude-code/session-id`
- `/claude-code/infra/deploy-state`

Dmitri can check those three paths in the account before the command runs. He should also know that the parameters are only part of the cleanup: `make reset` deletes the `agent-runtime` branch, closes open issues labeled `agent-building`, empties the screenshots and previews S3 buckets, and invalidates CloudFront caches.